A grants manager is getting a replacement laptop on Thursday. He plans to move his Claude data over with a zip file and assumes that the posters and presentations he made this quarter will travel with it.

They won't. In Claude Desktop for Claude for Government, designs and decks made with Design and Slides are kept on the user's computer and are available only there. The zip file that moves his data to another computer leaves them out. Before he hands in the old laptop, he should export the ones he wants to keep: click **Artifacts** in the sidebar, open each design or deck, and click **Export** (on versions earlier than 19.9903.0, click its title first). Exporting needs a mouse or another pointing device.

Design and Slides are in beta, require Claude Desktop 6.6395.0 or later, and must be turned on by administrators.